An automated browser workflow sometimes involves files: you ask Claude to save something from a website, or to work with a file that the site provides. For Claude in Chrome, Anthropic's extension for the Google Chrome browser on paid plans, fetching and opening those files depends on a permission granted at installation. That permission is named `downloads`, and it is on the list of permissions required to install and use the extension.